Hannah builds a research assistant for a small newsroom. She can't predict every action it will try, so she wants anything her rules don't cover to pop up for an editor during the day and be refused during unattended night runs.

The Claude Agent SDK's `canUseTool` callback, a function her app supplies, handles the daytime case. It is the sixth and last step of permission evaluation, and it decides a tool call that hooks, deny rules, ask rules, the permission mode, and allow rules left unresolved. She puts the editor's prompt there.

At night she uses `dontAsk` mode, in which this step is skipped and the tool is denied. In TypeScript:

```typescript
permissionMode: 'dontAsk'
```

One exception applies: a mod she installed, loaded through a plugin, can still approve some such calls in `dontAsk` mode.